**Cutting fabric between questions**

People using a sewing-pattern helper on Claude Haiku 5.5 mostly chat quickly, but sometimes leave to cut a piece. Logs show 3 gaps in every 40 lasting 10 to 40 minutes, and almost none over an hour.

That pattern calls for the 1-hour prompt cache duration rather than the 5-minute default. The any-model rule, which Haiku 5.5 follows, applies once about 1 gap in 20 or more falls between 5 minutes and an hour and few gaps exceed an hour, typical of a loop that waits on a person. The rule leaves a margin: the break-even, worked out from token counts, is about 1 turn in 30 on Claude Sonnet 5.5 and Claude Opus 5.5.

Model-specific guidance takes precedence. On Claude Fable 5.2, Fable 5.1, Opus 5.5 and Sonnet 5.5, keeping the 5-minute cache warm can cost less.